**Q: TikTok Ads is the platform that connects natively in the Small Business plugin's ad-manager skill, right? What does it pull?**

Right. In Anthropic's Small Business plugin, the ad-manager skill lists TikTok Ads as the native connected path, reached through the TikTok MCP. From it, Claude pulls spend, impressions, clicks, results and cost per result, and these are available at three levels: campaign, ad group and ad. Google Ads, by contrast, has no native connector in the skill. Canva is also listed as available, though it serves a different purpose: it generates creative assets from a written brief.